An organisation that wants its account upgraded for MCP access is pointed to Oxford Economics itself, at https://www.oxfordeconomics.com/ai-data-solutions/. This direction to get in touch with the company appears on the Claude marketplace listing for the plugin that gives Claude Oxford Economics research and forecasts, the Oxford Economics MCP connector.